**Planning a Google Cloud deployment with your own tool hosts**

Writing a custom worker is part of the job on Claude Models on Google Cloud (Anthropic managed) when agent tools should execute on your infrastructure. That worker is the process that claims sessions and carries out tool calls, and it must call the Environments Work endpoints. The capability is offered in beta there, and also in beta on the Claude API and on Claude Platform on AWS. It is the self-hosted sandboxes feature of Claude Managed Agents, whose beta header is `managed-agents-2026-04-01`.